**When Claude's work in Softr goes live**

Live publishing happens on the user's request: Softr's Claude marketplace listing says that "Claude can preview the result and, when you ask it to, publish live." Previewing lets Claude see what it built, and the user's instruction is what leads to publication. Both abilities come from the Softr connector, which connects Claude to the app builder Softr.